**When can I start testing my MCP implementation against an SDK that supports the upcoming spec? Do I have to wait for release day?**

You don't have to wait that long. The Model Context Protocol (MCP) release cycle has an SDK beta milestone 1.5 months before the specification release, when Tier 1 SDKs publish betas that support the frozen specification.

That milestone falls after the soft freeze (2.5 months before release), which fixes the release scope, and before the hard freeze (1 month before release), which restricts specification changes to critical fixes. The milestone covers Tier 1 SDKs, and what they publish at that point are betas.